**Comparison: four tool groups in Dagster+ MCP**

Dagster+ MCP appears in the Claude marketplace as a plugin for looking into issues in a Dagster+ deployment and acting on that deployment from Claude. Four of its tool groups, compared here, differ in size and in the verbs that open their names.

| Group | Tools |
|---|---|
| Assets | `get_asset`, `get_assets`, `get_asset_location`, `get_assets_locations`, `list_asset_checks` |
| Metrics | `get_asset_metrics`, `get_asset_selection_metrics`, `get_deployment_metrics`, `get_job_metrics` |
| Alert policies | `create_or_update_alert_policy`, `delete_alert_policy`, `get_alert_policy`, `get_alert_policies_as_document`, `get_alert_policies_for_job`, `get_alert_policy_notifications`, `list_alert_policies` |
| Issues | `create_issue`, `add_link_to_issue` |

Alert policies form the largest of the four groups, with seven tools, and issues form the smallest, with two. The asset group has five tools and the metrics group has four. Alongside the metrics tools, the plugin provides `get_deployment_info`.

The opening verbs separate the groups in another way. Every asset tool name starts with `get` or `list`, and every metrics tool name starts with `get`. Both issue tools start with verbs that make something, `create` and `add`. The alert policy group is the mixed one: it has `get` and `list` tools, and it also has one tool for creating or updating and another for deleting.

Two pairs in the asset group come in singular and plural forms, and the spelling needs care. The plural counterpart of `get_asset` is `get_assets`, while the counterpart of `get_asset_location` is `get_assets_locations`, with both nouns in the plural.